# Worked example: reading one API key object

This walkthrough calls the Claude API's beta List API Keys endpoint and interprets a key in the result. The curl request includes `anthropic-version`, a header that is optional for this endpoint:

```bash
curl https://api.anthropic.com/v1/organizations/api_keys \
    -H 'anthropic-version: 2026-10-21' \
    -H "Authorization: Bearer $ANTHROPIC_API_KEY"
```

An example entry from the `data` array of a 200 response:

```json
{
  "id": "apikey_01BcDeFgHjKmNpQrStUvWxYz",
  "created_at": "2024-10-30T23:58:27.427722Z",
  "created_by": {
    "id": "user_01WxYzAbCdEfGhJkMnPqRsTu",
    "type": "user"
  },
  "expires_at": "2024-10-30T23:58:27.427722Z",
  "key_type": "user",
  "name": "Developer Key",
  "partial_key_hint": "sk-ant-api03-R2D...igAA",
  "principal": {
    "type": "user_actor",
    "user_id": "user_01WxYzAbCdEfGhJkMnPqRsTu"
  },
  "scope": {
    "type": "workspace",
    "workspace_id": "wrkspc_01AbCdEfGhJkLmNpQrStUvWx"
  },
  "status": "active",
  "type": "api_key"
}
```

The object is identified by `id`, which here begins with `apikey_01`, and is labeled `"type": "api_key"`. Two timestamps appear, `created_at` and `expires_at`. The human-readable label is `name`, while `key_type` and `status` show a `"user"` key that is `"active"`.

The key itself is shown in shortened form as `partial_key_hint`, here `sk-ant-api03-R2D...igAA`. The `scope` object has type `"workspace"` and names the Workspace in `workspace_id`.

Two objects refer to an identity. `created_by` holds the `id` and `type` of the creator. `principal` has type `"user_actor"` and a `user_id`. Both contain the same user ID in this example, yet they correspond to different filters on `GET /v1/organizations/api_keys`. To find keys by the User who created them, use `created_by_user_id`. To find keys by the user or service account that they act as, use `principal_ids[]`.